**Worked Example: A Compact Agent Inventory With the `ant` CLI**

The goal is a short list of agents from the Claude API showing only the ID, name and model of each, in a form that shell tools can filter.

Agents are in beta, so the `ant` CLI addresses them as `beta:agents`. No `--beta` flag is required, because commands under the `beta:` prefix send the matching `anthropic-beta` header themselves. That flag serves only to replace the default header.

```bash
ant beta:agents list --transform "{id,name,model}" --format jsonl
```

```jsonl
{"id": "agent_011CYm1BLqPX...", "name": "Docs CLI Test Agent", "model": "claude-opus-5-6"}
{"id": "agent_011CYkVwfaEt...", "name": "Coffee Making Assistant", "model": "claude-opus-5-6"}
{"id": "agent_011CYixHhtUP...", "name": "Coding Assistant", "model": "claude-opus-5-6"}
```

Three behaviors produce this output. First, the list endpoint auto-paginates, so the script contains no paging loop. Second, `--transform` takes a GJSON path, a query expression for JSON, and evaluates it on every agent separately. It doesn't see the envelope that wraps the items, which is why the path names `id` directly. Third, `--format jsonl` puts one item on each line, so a line filter keeps whole records:

```bash
ant beta:agents list --transform "{id,name,model}" --format jsonl | grep Coffee
```

For bare names with no JSON or YAML syntax around them, combine YAML output with raw output:

```bash
ant beta:agents list --transform name --format yaml --raw-output
```

On its own, `--format yaml` gathers the list's items into a single YAML list. Adding `--raw-output` makes the strings chosen by `--transform` print as plain lines.

If a path matches nothing in some item, `ant` prints that item whole and doesn't fail.